Mei is about to reinstall Claude Code. It won't start, and the message says it couldn't load her organization's settings because `Anthropic asked it to retry shortly`. She is a research engineer with a deadline, and reinstalling is the only idea she has.

The recommended fix is to wait and retry. Her organization's settings must load before a session starts, and for the causes `timed out`, `Anthropic returned an error` and `Anthropic asked it to retry shortly`, she lets the `Claude Code can't start this session yet` dialog retry. It closes and the session starts as soon as the settings load. If she ran a non-interactive command or background session, which exits with status 1, she runs it again later. Should the message keep appearing, she checks status.anthropic.com.